**Can my agent loop strip thinking blocks before returning tool results?**

*They look empty, so I planned to filter them out. Also, calls with `tool_choice` set to `any` show none at all. Model is Claude Haiku 5.5.*

Keep them. With Claude Haiku 5.5, pass `thinking` blocks back unmodified along with the tool results; their text is empty by default, but each carries a `signature`. The missing blocks are a separate behavior: a forced tool call skips thinking. When `tool_choice` is `any` or names a specific tool, the response begins directly with the tool call. To give the model room to think first, describe in the prompt when the tool should be used and send:

```json
"tool_choice": {"type": "auto"}
```